The `content_block_stop` event separates finished tool calls from unfinished ones in a Claude Sonnet 5.6 stream that uses structured outputs or strict tool use. A call that never gets this event has to be discarded. That means two things: your code doesn't run it, and your code doesn't send it back to the API. Be ready for the same stream to end with an `error` event.